The support-desk runbook in anthropics/single-agent-loop-kit advises answering each of Claude Code's check-ins, the stops where it reports and asks a question, on its own. Its reasoning is that approving two stops in one message means the first is never read. Should Claude Code run past a stop, the user says "stop and give me the check-in for the last step". A user who carries on past the fold of the first subagent can expect one check-in per change.